**Exact commands to bring down a Claude Enterprise MCP tunnel stack on Helm? Connectors are already gone.**

Scale the deployment to zero, wait until the gateway pods are deleted, then uninstall the release:

```bash
kubectl -n mcp-tunnel scale deployment/mcp-tunnel --replicas=0
kubectl -n mcp-tunnel wait --for=delete pod --timeout=330s \
  -l app.kubernetes.io/instance=mcp-tunnel,app.kubernetes.io/component=gateway &&
  helm uninstall mcp-tunnel -n mcp-tunnel
```

The wait allows up to 330 seconds, and the `&&` means the uninstall runs only if it succeeds. On a timeout, don't rerun blindly: look for a stuck pod with `kubectl -n mcp-tunnel get pods` first, then run the commands again. Swap in your install name if it isn't `mcp-tunnel`, and repeat on every install. Argo CD and `kubectl apply` installs omit the `helm uninstall` part and its `&&`.